To record the purpose of a Claude Tag Bundle (a named set of access for Claude in Slack) at creation, a caller can send as much as 2,000 bytes of UTF-8 text. White space at the start and end of that text is stripped. Sending null or only blanks produces a Bundle that has no such text. The field for this in the beta Create Bundle request of the Claude Tag API is the optional `description` parameter.